Context degradation, where added context worsens an AI model's answers and the middle gets lost first, has a straightforward countermeasure when prompting Claude: put the most important instructions at the beginning and end of the context. A prompt writer should not rely on the model to give equal weight to everything in between. The advice follows from transformer attention patterns, which naturally weight the edges of the context window more heavily than the middle.